To receive the frames of a participant's shared screen with the Zoom Meeting SDK on Windows, a renderer has to be attached to that participant's user ID with the share data type. Saving the frames is an optional extra. In the example from the partner-built Zoom plugin (Anthropic's knowledge-work-plugins repository), file output is turned on only after the attachment returns `SDKERR_SUCCESS`, through a method of the example's delegate class:

```cpp
g_shareDelegate->enableFileOutput("share_capture.yuv");
```

The attachment itself is made by calling `subscribe(userId, RAW_DATA_TYPE_SHARE)` on an `IZoomSDKRenderer`.